Turning a run-once Claude Agent SDK agent into one that can chat takes only a thin HTTP layer that receives later messages and resumes the matching conversation. About 100 lines of Python with FastAPI cover it in the Claude Cookbook. One warning comes with that small size: callers are not authenticated by the app, and auth must be supplied by a gateway standing between the caller and the agent container. The app in question is `hosting/server.py` from the "Hosting your agent" recipe.